**Follow-up prompts for Claude in the credit memo workflow**

Claude can keep refining a credit review after its initial brief. Back in the first conversation with Claude, the one that ran the policy check, the user can ask what has moved since the last credit cycle: "what changed vs. the FY24 review — leverage, coverage, working capital". Claude can also pressure-test an assumption, such as a revenue growth rate, against the borrower's own commentary to see whether anything in it should move a cell in the model.